`permissions.blockWritesOutsideWorkingDirectories`, a setting in Claude Code, applies in every permission mode. It governs the Write, Edit, and NotebookEdit tools, which refuse paths outside the working directories when the setting is in place. Whichever permission mode Claude Code is running in, those three tools stay inside the project. Shell commands, MCP tools, and hooks aren't covered.

```
permissions.blockWritesOutsideWorkingDirectories
```